Laying out a trip day by day in the travel demo of Anthropic's anthropics/commerce-agents repository draws on products the session has seen to fill each day, while `note_trip_plan` is the route by which the night structure gets recorded. The tool that does this is `present_itinerary`, and the file that registers it is `api/itinerary.py`.